**When something keeps rewriting a link**

A build tool or file watcher that keeps rewriting a symlink can make Claude Code refuse the same path repeatedly. Track down that process, or have Claude work with the file's resolved path in place of the linked one. If a link on the path or at a Grep or Glob search root was swapped after the permission check, the reason given is `its symlink resolution changed after permission was checked`. If a directory on a write path stopped resolving to the approved place, it reads `its parent-directory symlink resolution changed after permission was checked`.